**New to this. What goes in the `{directory_connector_id}` slot when I deny a connector request with the Claude API? The connector's name?**

It takes an ID string, not a name. In `POST /v1/organizations/connector_requests/{directory_connector_id}/deny`, the path parameter `directory_connector_id` is the ID of the connector's listing in the connector directory, and it is prefixed `mcpd_`.

You'll find the same value as `directory_connector.id` on Connector Requests (members' gathered requests for a connector) and on Connector Request Blocks (which stop members from asking for a connector). Copy that nested field into the path. The Deny Connector Request endpoint is in the beta Connectors API, needs the `anthropic-beta: ce-connectors-2026-09-16` header, and serves Claude Enterprise organizations only, except those with HIPAA readiness enabled.